A marketing coordinator reports that one of several attachments she gave Claude in PowerPoint never seemed to arrive, and she can't remember which. Her administrator, at a Claude Enterprise organization that sends Office agents telemetry to its own OpenTelemetry collector, can look it up.

Each upload produces a `file.upload` span with these attributes:

- `file.upload.filename`: the original filename
- `file.upload.size_bytes`: the file size
- `file.upload.mime_type`: the MIME type
- `file.upload.file_id`: the Anthropic Files API identifier
- `file.upload.success`: a boolean

He finds her turn, checks for the span where `file.upload.success` is false, and reads its filename, size and type. The filename counts as user-generated content and reaches the collector unredacted. This span exists only when users sign in with a Claude.ai account; Amazon Bedrock, Google Vertex AI and gateway deployments don't offer file upload.